**A quick update from the terminal**

Priya, a data analyst at a retail chain, has corrected a mistake in the instructions of a chart-making skill. She has a terminal, an Anthropic API key and the skill's ID, and she would rather not write a program for one upload.

A single curl command to the Claude API's beta Create Skill Version method does the job:

```bash
curl https://api.anthropic.com/v1/skills/$SKILL_ID/versions \
    -H 'Content-Type: multipart/form-data' \
    -H 'anthropic-version: 2026-10-21' \
    -H "Authorization: Bearer $ANTHROPIC_API_KEY" \
    -F 'files[]=@/path/to/file'
```

She sets `SKILL_ID` to the skill's identifier and `ANTHROPIC_API_KEY` to her key, then replaces `/path/to/file` with the real path. The key travels as a Bearer token in the `Authorization` header. All uploaded files must be in the same top-level directory and include SKILL.md at its root. A 200 response contains a `BetaSkillVersion` object whose `type` is `"skill_version"`.